When Salesforce in Claude reached general availability, it gained skills in three new areas: Marketing, Revenue Cloud, and B2B Commerce. These joined the sales skills, built by Salesforce, that the Claude plugin already carried. The claude.com changelog announced the added skills in the same entry that declared the plugin generally available on Team and Enterprise plans.